**New to this. What inputs does the Admin API call for revealing a tunnel token need from me?**

Very few. The Claude Admin API's Reveal Tunnel Token endpoint, `POST /v1/organizations/tunnels/{tunnel_id}/reveal_token`, has a single path parameter: `tunnel_id`, a string holding the ID of the Tunnel whose connection token you want.

Two headers are defined for it as well. `anthropic-version` is optional, and `anthropic-beta` names the beta you are using. Because the endpoint is deprecated, existing integrations set that header to `mcp-tunnels-2026-05-19` and rely on the `org:manage_tunnels` scope during the migration window, after which the endpoint will be removed. If you are building something new, use `/v1/tunnels` on the Claude API instead.